An admin who wants to set which teams can use Cowork, Code, web search, connectors and other capabilities does it by creating groups, assigning custom roles and scoping capabilities team by team. In enterprise deployments of Claude Cowork, this mechanism is called role-based access controls. Anthropic shows it in practice in the on-demand webinar "Deploying Claude Cowork across the Enterprise — with PayPal."